**Q: Who hands out SEP numbers for MCP? I assumed a maintainer picks the next free one.**

Nobody picks one. Under SEP-1850, accepted on 2025-11-28, the number of a Model Context Protocol (MCP) proposal, or SEP, is always the number of the pull request that introduces the SEP file. That link eliminates manual bookkeeping. SEP-1850 itself follows the pattern, since its pull request is #1850.

The number also determines the file's location. Every SEP lives in the MCP specification repository at this path:

```
seps/{NUMBER}-{slug}.md
```

The `seps/` directory is the single source of truth for all SEPs. If an earlier GitHub issue discussed the idea, its number is not used for the SEP. SEP-1850 is a Final, historical record of the workflow as accepted.